**Q: I'm new to this. When I write the prompt for the agent that double-checks reported security bugs, should I tell it to be skeptical and try to prove each one wrong?**

Yes. Anthropic's guide "Using LLMs to secure source code" advises prompting the verification agent to disprove what the discovery agent found. Have it assume each finding is a false positive, meaning not actually exploitable, and search for reasons the finding is wrong. Also include clear criteria it can use to decide that a finding is a true positive.

The adversarial approach matters most when the discovery agent's output doesn't include a proof of concept. The aim is to exclude as many non-exploitable findings as possible, which reduces the effort spent on manual review.